**Decision guide: MCP tunnel problems with more than one way out**

Three problems on a Claude Enterprise MCP tunnel leave you a choice. For a research preview tunnel, the guidance applies only on release 3.0.0 or later.

**cosign prints `tuf refresh failed` during release verification.**

- If you can change network rules, allow the connection to `tuf-repo-cdn.sigstore.dev`.
- If you can't, verify from another machine.
- Installing the chart or image anyway isn't among the options while verification fails.

**The tunnel has no room for another tunnel client.** Each tunnel has a maximum number of clients. One that is refused waits and repeats `relay authenticated` in its log.

- If a client is unneeded, stop it and stay below the maximum.
- On Helm, lowering `gateway.replicaCount` and applying the change does the same job.
- If a Helm install has to run right at the limit, change its rollout strategy.

**Sign-in redirects to a tunnel address that doesn't load.** The goal is fixed: members' browsers need a sign-in URL they can reach. The route to it depends on how Claude finds the OAuth endpoints.

- With a Tunnel OAuth configuration, the claude.ai settings that name the endpoints, set **Authorization endpoint** to the reachable sign-in URL.
- Without one, choose how Claude finds the endpoints and apply that method.